With the server of self-hosted Claude Managed Agents installed on GKE, the last install step brings up the dispatcher and sandbox pods in the `cma` namespace. First write down the platform (`platform: gke`), your registry (`image.registry`), what sandboxes may reach (`egress.mode`), the cluster addresses to block (`egress.clusterCIDRs`) and the path to the servers (`egress.cmaServer`). Repeat the `release` line from `cma-server-values.yaml` too, or later `helm upgrade` runs are refused. All of this goes in `cma-values.yaml`, which you pass to Helm from the top directory of the extracted release archive:

```bash
helm install cma kubernetes/chart --namespace cma -f cma-values.yaml --wait
```